Building a Transcript path out of a `wrkspc_` ID won't reach the file in an Enterprise Frontier Safeguards (beta) Case bucket. Folders under `transcripts/flagged/` on Amazon S3 use the workspace's UUID, such as `4da8b33b-8235-3151-ffb5-1e5cc2230505`, or `default` for messages naming no workspace, whereas `workspace_id` holds the `wrkspc_` form. To open the readable copy of a message in a Safety Case, Anthropic's request to investigate, read `transcripts[].object_key` instead. Handle two gaps: a `null` key, meaning Anthropic kept no copy, and an object missing from the bucket.